**From groundwork to delegation: how AI Fluency for Scientists is organized**

The Claude Academy course AI Fluency for Scientists (beta) is divided into six parts, in this order:

1. Lay the groundwork
2. Give AI the context and goals it needs
3. Build good habits for working with AI
4. Learn to work agentically
5. Find the edge of Claude's evolving capabilities
6. Set benchmarks for the progress that matters to you

Planning comes first. Before handing any work to an AI, a scientist is advised to work out how the collaboration will run and which data they are comfortable sharing. "Lay the groundwork" ends with an understanding of different collaboration approaches and a set of personal rules for sharing.

Context comes second. The course teaches that AIs tend toward generic answers when they know nothing about the user's work. Learners find out what an AI needs to know in order to be helpful, give it their research, methods and goals, and make that context persist from one session to the next. They also come away with five experiments to try.

The third part supplies seven habits that apply to any AI tool and leave the thinking and the decisions with the scientist.

The fourth part introduces agentic work, which means handing over a whole workflow instead of steering each move. In a chat the user directs every step, so the AI saves time only while the user is present. Delegation brings a second requirement: knowing whether the result can be trusted. Learners finish with a tested skill that performs part of their work the way they would, and an agent that reports on their field weekly.